**Q: New to this. I figured mcp-usage is the Axe Accessibility skill for getting everything installed and logged in. Correct?**

Not quite: setup belongs to mcp-setup. In Deque's Axe Accessibility plugin for Claude, the mcp-setup skill is meant for requests such as "set up Axe MCP", "configure the Axe MCP Server", "install axe accessibility tooling", "connect Axe MCP" or "authenticate axe". The Axe MCP Server is the component of the plugin that runs on your own computer. The mcp-usage skill applies under a different condition, when the server's analyze and remediate tools are already available and the task concerns accessibility.